**Q: I asked `claude -p` to run tests in the background, and the JSON `result` holds only a short follow-up. Where did Claude's earlier answer go?**

Background work can start another turn, and in Claude Code's `--output-format json` output the `result` field carries only the last turn's text. That text may be just a brief follow-up.

On Claude Code v2.1.353 or later, look in the `earlier_results` array. It lists Claude's answers from earlier turns as strings, oldest first, and appears only when Claude answered in an earlier turn. This jq filter prints the earlier answers and then the final text:

```bash
claude -p "Run the test suite in the background and report the result" \
  --allowedTools "Bash" \
  --output-format json \
 | jq -r '.earlier_results[]?, .result'
```